# Decision guide: which Claude Sonnet 5.6 changes apply to your setup?

Some breaking changes in Claude Sonnet 5.6 depend on your platform, and others on the model you are leaving. Answer each question for your own Messages API code.

**Do you run computer use on Amazon Bedrock with Claude Sonnet 5.5 or Claude Haiku 5.5?** Those models accept `computer_20251124` there. Claude Sonnet 5.6 returns a 400 error for it and for all other earlier versions. Switch to the `computer_toolset_20260801` toolset, take out the old tool's beta header, and rework the request and agent loop to handle multiple actions arriving in one turn.

**Do you call a regional endpoint on Claude Models on Google Cloud (Google managed)?** Claude Sonnet 5.6 isn't served from it. Pick either a global or a multi-region endpoint.

**Does your Claude Sonnet 4.5 or Claude Haiku 4.5 code send `output_format`?** The parameter is deprecated and yields a 400 error when the `structured-outputs-2025-11-13` beta header is absent. Relocate the value to `output_config.format`. The SDK names are `OutputConfig.Format` in C# and Go, `outputConfig.format` in Java and PHP, and `output_config.format_` in Ruby.

**Do your batch requests rely on the `output-300k-2026-03-24` beta header?** It gives Claude Sonnet 5.6 no extra output. Cap `max_tokens` at 128,000 and spread longer work over several requests. An over-limit request ends as `errored` even though its batch was created.

**Are you leaving Claude Sonnet 4?** Teach your stop reason code about `model_context_window_exceeded`, which Claude Sonnet 5.6 returns when a response fills the context window.

**Does any code expect to read advice from the advisor tool (beta)?** On Claude Sonnet 5.6 it can't, because the advice arrives encrypted in an `advisor_redacted_result` block.